A farm equipment dealer is moving its parts lookup assistant from Microsoft Foundry to Amazon Bedrock. The developer wonders whether the rule for getting replies without up-front reasoning changes with the host.

It depends on the model, and it is identical across platforms. To turn off thinking, Claude Opus 5 and Claude Haiku 5.5 take the `disabled` thinking type, while Claude Sonnet 5.5 takes `between_tools`. All three allow this only at `high` effort or lower.

The feature is stable, with that same rule, on every supported platform: the Claude API, Amazon Bedrock, Amazon Bedrock (bedrock-runtime), Claude Platform on AWS, Claude Models on Google Cloud in both the Anthropic managed and Google managed forms, and Microsoft Foundry. The dealer's choice of thinking type and effort level can stay as it is through the move, provided the model stays the same.